"What changed?" is the question that picks the remedy for a broken Amazon S3 bucket in the Enterprise Frontier Safeguards (EFS) beta. After looking up the status of the customer-owned bucket, consider four causes. Someone may have removed the IAM roles. The bucket's KMS key may be disabled or queued for deletion. The workspace's customer-managed key, where one exists, may have failed, and it has its own recovery steps. Or Anthropic may be blocked until its AWS account is added to an AWS organization policy.